**Anthropic's SCCs for data transfers outside of Brazil**

For international data transfers outside of Brazil, Anthropic disclosed that it uses Standard Contractual Clauses, abbreviated SCCs. Its Privacy Policy was expanded to reflect this in the revision that took effect on December 17, 2024. The added material went into the part then numbered Section 12 and titled Supplemental Disclosures for Residents of Brazil.